**Does every `at capacity` message from a Claude Enterprise MCP tunnel client need follow-up, or can some be ignored?**

There is one exception. An older `at capacity` line from a Helm pod that currently shows `2/2` under `READY` doesn't call for troubleshooting. Any other `at capacity` line in the `tunnel-client` log should send you to the troubleshooting steps for a tunnel that is at capacity. The exception covers Helm pods only, so a line found on Docker Compose gets followed up. On Helm, check the pods' status with this command, swapping in your install's name if it isn't `mcp-tunnel`:

```bash
kubectl -n mcp-tunnel get pods -l app.kubernetes.io/component=gateway
```